**The incident.io connector for Claude: an overview**

The Claude marketplace on claude.com includes a listing for incident.io, offered with an "Add to Claude" option. Its tagline is "See and manage everything in incident.io". The listing presents the connector as a way to run a full incident.io workspace from Claude, in one place and without switching between tools.

The capabilities that the listing claims fall into three groups.

The first group is day-to-day response. Users can declare an incident and triage it, acknowledge pages (the listing uses the short form "ack"), look up who is on call, and keep track of follow-ups.

The second group is analysis across the organization. The listing names three subjects that the connector can analyze: trends in incidents, the rates at which escalations get a response, and alert noise.

The third group concerns context and review. Users can browse their incident.io catalog, query telemetry from observability tools that are connected, and run structured operational reviews. The telemetry claim carries a condition, since it applies only to observability tools that have been connected.

Taken together, the three groups cover the live handling of an incident, the study of patterns over many incidents, and the supporting information a team consults. The listing closes its description with the line "Everything your team needs to stay on top of things, without the tab juggling."